Arjun, a data engineer, finds all his Claude Code requests refused with a message about spending. He is sure he barely used it this week. His company sends Claude Code traffic through a server that it hosts itself, and he asks Mei, who runs that server, what happened.

That server is a Claude apps gateway, and the message is its spend limit message. It means spending reached a cap that the admin set on the self-hosted gateway. The cap can be the developer's own or a shared one, so Arjun's light usage doesn't rule out a shared cap being reached.

The gateway blocks his requests until one of two things happens: Mei raises the cap, or the cap resets. Waiting for a reset only works if the cap is above $0. With a $0 cap, Mei has to raise it.